**First-pass yield and the rework column**

Whether a plant's export has a rework column decides how quality is computed for OEE. With rework present, quality means first-pass yield: good ÷ (good + scrap + rework). Without it, the formula is good ÷ (good + scrap), followed by the caveat "no rework column, so first-pass yield could not be applied." That caveat belongs only to exports lacking the column. Whichever convention applies is stated beneath the OEE table each time the report runs, as required by the `daily-production-report` skill in the Claude for Manufacturing plugin.